**Q: Support bot on the Claude API. It starts in triage, then moves to billing, where I add the refund tools. Cache reads vanish at the handoff. Why?**

Tool definitions are rendered first, at position 0 of the prompt, ahead of `system` and `messages`. Because prompt caching is a prefix match, any edit to that list invalidates the whole cache. Adding a tool does it, removing one does it, and so does simply reordering them.

Send one tool set, refund tools included, for the full conversation, and express the triage-to-billing switch another way. You have two options. State the mode as message content, so it lands after the cached history. Or define a tool whose job is to record the mode transition, and let Claude call it when the conversation moves on.